A data engineer copying code from a tutorial searches the `anthropic` Python package for a function that generates a document and reports which files were downloaded. He is looking in the wrong place, because the function he saw is a helper from the tutorial itself.

The Claude Cookbook notebook "Claude Skills for financial applications" (October 15, 2025; Anthropic SDK 2.0.0 or later) generates every document with its helper `create_skills_message`. The helper takes the client, the prompt, a list of Skills and a `prefix`, and it returns two values: the API response and a list of file download results.

```python
excel_response, excel_results = create_skills_message(
    client,
    excel_pipeline_prompt,
    [{"type": "anthropic", "skill_id": "xlsx", "version": "latest"}],
    prefix="pipeline_1_metrics_",
    show_token_usage=False,
)
```

Here `client` is `Anthropic(api_key=API_KEY)`, `excel_pipeline_prompt` is the text describing the workbook, and `xlsx` is Anthropic's Excel Skill. Token counts come from `excel_response.usage`.